Ingrid had a session send a forbidden delete after deploying her new traffic rules, saw a 403 come back, and was ready to close the ticket.

A 403 alone isn't proof. In Claude Code's self-hosted Agent Proxy, it can come from her request hook, the `request` executable that blocks or answers traffic, but it can also come from Anthropic's check. To confirm that the installed hook works, send one request from a session that the hook blocks or answers. Aim it at a path that doesn't exist or another safe target. Then find that request's `agent_proxy_hook_answered` line in the proxy's log and check that its `reason` is `block` or `respond`. Ingrid repeats the delete against a made-up repository path and reads that line.